**Picking a bundled connector**

Claude Desktop on 3P (third-party) ships with built-in MCP servers, and their fields differ from one to the next. GitHub, for example, can go without an OAuth `clientId` because users may connect through their GitHub CLI sign-in. The option called Web search in the app corresponds to `websearch`, and Microsoft 365 corresponds to `microsoft365`. An administrator selects one by putting that value in the `server` attribute of a `managedMcpServers` entry.